**Claude asks, your code executes**

Some Claude API integrations need shell commands chosen by the model but carried out by the developer's own program. In that arrangement Claude sends a request naming a command, the program runs it in a bash session that it owns and keeps alive, and the output travels back to Claude as a tool result. The feature built for this is the bash tool (`bash_20250124`). It is classed as a client tool, which means execution never happens on Claude's side.